**The `*` wildcard in Claude Code Bash rules**

In a Bash permission rule, written `Bash(specifier)`, the `*` matches any text, spaces included. It may sit at the start, in the middle, or at the end of the rule, which lets a single rule cover a family of commands. Leaving it out makes the rule exact: `Bash(npm run build)` matches `npm run build` and does not match `npm run build --watch`.

```
Bash(* --version)       start
Bash(git log * main)    middle
Bash(npm run *)         end
```